A freelance developer quoting a job for a car-rental firm lists the provisioning chores for a tunnel to the fleet MCP server: get a tunnel, make certificates, upload one of them, fetch a token, save it all. She budgets a day for scripting.

One command does the whole list. `setup init`, from the setup component of MCP tunnels on Claude Platform (research preview), works in this order:

1. It attaches to an existing tunnel, or creates one if no tunnel ID is supplied.
2. It generates a certificate authority (CA) and a server certificate.
3. It registers the CA.
4. It retrieves the tunnel token.
5. It writes all outputs to the `--output` destination.

```bash
docker compose run --rm setup init --api-url "$API_URL" --output dir:/path --token-version 1
```

The command authenticates through Workload Identity Federation, so the federation environment variables have to be set before it runs.